**Q: Sonnet and Haiku with the advisor feature on Google Cloud, the Anthropic-managed offering: what versions are in?**

Four Sonnet versions and two Haiku versions are listed for the advisor tool on Claude Models on Google Cloud (Anthropic managed):

- **Sonnet:** Claude Sonnet 5.6, Claude Sonnet 5.5, Claude Sonnet 5 and Claude Sonnet 4.6
- **Haiku:** Claude Haiku 5.5 and Claude Haiku 4.5

These apply to the Messages API, where the tool is in beta and requires the header `advisor-tool-2026-03-01`. The advisor tool lets a faster, lower-cost executor model get strategic guidance from a higher-intelligence advisor model during generation. The same platform's list also includes Opus, Fable and Mythos models.